A franchise gym company wants a per-subsidiary count of March's desktop conversations with Claude. The developer hunts for a query parameter that names the subsidiary and finds none.

`GET /v1/compliance/apps/sessions/local`, the Compliance API list of sessions on users' machines for Claude Enterprise organizations, has no organization or user filters, unlike the remote session list. It returns metadata, without transcript content, for every linked organization the key can read. Narrow it by time instead, using `created_at.gte`, `created_at.gt`, `created_at.lt` and `created_at.lte`, then group the results by `organization_uuid` in your own code. Every bound is an RFC 3339 timestamp and must carry a UTC offset.

```bash
curl --fail-with-body -sS -G \
  "https://api.anthropic.com/v1/compliance/apps/sessions/local" \
  -H "x-api-key: $ANTHROPIC_COMPLIANCE_ACCESS_KEY" \
  -H "anthropic-version: 2026-10-21" \
  --data-urlencode "created_at.gte=2026-03-01T00:00:00Z" \
  --data-urlencode "created_at.lt=2026-04-01T00:00:00Z"
```